# Troubleshooting: rewinding files after an Agent SDK run

These entries concern file checkpointing in the Claude Agent SDK, which backs up files before Write, Edit or NotebookEdit changes them so that they can be restored to a checkpoint (the UUID of a prompt that started a turn).

**"I can't find `--rewind-files` in `claude --help`."**
That is expected. The help output omits the flag, yet the Claude Code CLI takes it. The full command is:

```bash
CLAUDE_CODE_ENABLE_SDK_FILE_CHECKPOINTING=true claude -p --resume <session-id> --rewind-files <checkpoint-uuid>
```

**"My SDK code never set an environment variable. Do I need one on the command line?"**
Yes. The SDK enables checkpointing for you, and a direct `claude -p` run does not have that help. Set `CLAUDE_CODE_ENABLE_SDK_FILE_CHECKPOINTING` yourself, as the command above does with `true`.

**"My TypeScript program crashed before it reached the rewind step."**
In the TypeScript SDK, a single-shot `query()` throws once it has yielded an error result. Wrap the loop that collects the session ID and checkpoint UUIDs so that execution continues:

```typescript
try {
  for await (const message of response) {
    // capture message.uuid and message.session_id here
  }
} catch (error) {
  console.error(`Session ended with an error: ${error}`);
}
```

When the failure was an error result, the loop has already captured those values. A connection or process failure yields no result message at all, so confirm that both values exist before you rewind.

**"The rewind ran, but one file still has its changes."**
Check how the file was edited. A change from `sed -i` or another Bash command is left in place unless a tool such as Write or Edit had modified that file in the main conversation. Subagent edits aren't tracked; edits from a skill with `context: fork` running in the foreground are.